Suppose a wall display redraws Claude token and spending charts every ten seconds. Calling the API on each redraw would exceed the supported sustained rate, so the display should read from a cache that is refilled no more than once per minute. Going faster is acceptable briefly, as when fetching successive pages of a large dataset. These polling recommendations apply to the Usage and Cost API, the legacy reporting API for Claude Console organizations.